**When prefilling XML with Claude, what goes in which turn? A concrete walkthrough would help.**

Prefilling means writing the start of Claude's reply yourself. It isn't supported on Claude 4.6 and later models or Claude Mythos Preview; use system prompt instructions there, or structured outputs on models that support it.

On a model that supports prefilling, Anthropic's sales-report example splits the work this way. The user turn carries the whole `<report>` template. The `Assistant` turn holds only the template's opening lines, cut off inside a tag:

```xml
<report>
    <summary>
        <metric name=
```

Claude's reply resumes exactly there:

```xml
"total_revenue">$842,567.00</metric>
        <metric name="units_sold">15,238</metric>
```

It runs through to the closing `</report>`, and the three prefilled lines aren't repeated in the reply.